Anthropic's example Python async tool loop for the Claude Messages API stores a response in `messages` only once each of its tool calls has a result. This matters during a hold, when the loop leaves Claude's `wait` call unanswered until a running call finishes. An error during a hold can't leave a call unanswered in the history. A held wait call isn't in `messages` when the loop stops, so it needs no answer.